Screenshots for a setup guide were captured a month before an architecture-proposal writer launched, and now they don't match what new clients see. The app uses Linked billing (Claude Platform OAuth, in beta), where a client approves a link on an approval page so that the app can bill Claude API requests to the client's organization.

That page changes with the app's status. The old images show it as it appears while an app is in testing, in review, or not approved: the amount field for the monthly spend limit is prefilled with $50 USD, and **Continue without a limit** is absent. For a live app, the field begins empty and **Continue without a limit** is available. The guide needs fresh captures from the live app, with a note that the earlier layout returns while a later change is under review.